The Orla connector for Claude attaches one requirement to all of its writes: each takes an idempotency key. An idempotency key is an identifier sent with a call so that a repeat of the same call can be recognised as a repeat. Orla's listing gives the consequence directly, stating that "a retried call cannot become a second transaction" in the user's books.